**Missing Chat, Cowork and Advanced file analysis switches**

Anyone looking in the Setup window of Claude Desktop v5.1231.0 (2026-11-10) for separate Chat, Cowork or Advanced file analysis switches would not find them from 12:00 PM PT on November 10, 2026, on a third-party (3P) deployment. A single control replaced them, one that sets the value of `desktopHome` and is labeled Unified Claude.